Classic and Granular scopes can be mixed in the same Zoom app, according to the OAuth skill of the partner-built Zoom plugin for Claude. Its example requests two Classic scopes, `meeting:read` and `user:write:admin`, alongside one Granular scope, `meeting:write:invite_links:admin`, all in a single space-separated value:

```
scope=meeting:read user:write:admin meeting:write:invite_links:admin
```